**Pairing a message with its saved computation**

To reuse earlier work, Claude needs a way to find the results that belong to a given input. A message beginning "Summarize this long text" can be kept alongside the outcome of its three preprocessing steps, which are tokenization, embedding creation and added context. A store of such pairs behaves like a lookup table from input messages to computational results. That store is the cache in prompt caching, a feature for Claude with Amazon Bedrock that keeps the work it would otherwise throw away.